**Why a slow command stopped at its timeout in Claude Code**

If a long Bash command in Claude Code was stopped at its timeout instead of carrying on, check whether background commands are disabled. With backgrounding available, Claude Code can move a command that runs out of time into the background. Setting `CLAUDE_CODE_DISABLE_BACKGROUND_TASKS` removes that option, and so does launching in bare mode, which leaves the command to end at the timeout. When a command needs a different amount of time, the Bash timeout environment variables are the settings that control it.